Unit tests at Farid's fintech startup have to run offline, so he fakes every outside service with a saved reply. His newest code reads the contents of a Claude Tag Bundle, and so far his fake reply is a guess scribbled from memory.

The code calls the Claude API's beta Get Bundle Plugins endpoint, `GET /v1/organizations/claude_tag/bundles/{bundle_id}/plugins`, which returns the identifiers of the Plugins a Bundle holds. A successful response has status 200 and looks like this:

```json
{
  "bundle_id": "capp_011CZkZjLP1cWxj5EtMmdgbq",
  "plugin_ids": [
    "plugin_01JyHfbRkZvD1gW7oTqXc3Ne"
  ],
  "type": "bundle_plugins"
}
```

Farid can save this JSON as his test fixture. It shows the Bundle's `capp_` identifier in `bundle_id`, one Plugin identifier in the `plugin_ids` array, and the `type` value `"bundle_plugins"`.